Leila manages collaboration tools for an engineering firm and wants to label meeting rooms by pointing at a site, not at a single room. The Zoom Rooms API has an operation summarised as "Assign Tags to Zoom Rooms By Location ID". The Zoom plugin's `rooms.md` reference in the anthropics/knowledge-work-plugins repository gives its operation ID as `AssignTagsToZoomRoomsByLocationID`.

```
PATCH https://api.zoom.us/v2/rooms/locations/{locationId}/tags
```

The path takes a `{locationId}`, which separates it from `PATCH /rooms/{roomId}/tags` (`AssignTagsToAZoomRoom`), the call that assigns tags to a room by its room ID. Although the path begins with `/rooms/locations`, the reference groups the operation under Zoom Rooms Tags, not Zoom Rooms Location. Leila checks its Zoom API Hub operation page for the exact scopes before implementation.